Olu handles releases for a Model Context Protocol (MCP) SDK. The newest published build is `1.0.0-rc`, and he considers it finished in all but name. He plans to cite it as the production-ready version when his team asks for a higher official rating.

The MCP SDK tier requirements define a stable release as a published version explicitly marked as production-ready. The example given is version `1.0.0` or higher without a pre-release identifier such as `-alpha`, `-beta` or `-rc`. Olu's build carries `-rc`, so it doesn't match that example. Publishing `1.0.0` with no suffix would.

The definition matters because Tier 2 requires at least one stable release and Tier 1 requires a stable release with clear versioning. Tier 3, the experimental tier, doesn't require one.